Many decisions that once came up during code review have moved forward into the planning layer in AI-native coding workflows, Anthropic wrote on May 27, 2026. One company treats the plan as a quality gate for the whole team. Its VP of AI claimed that ensuring plan quality at the start pays off markedly downstream: "You end up with a lot better code at the end of it." That executive is David Loker, and the system he was describing is CodeRabbit's Claude-based team-wide planning system.